**Agency temps and vendors in the claude-for-legal worker-classification skill**

The worker-classification skill in Anthropic's claude-for-legal repository describes two structures in which a third party stands between the company and the worker. With a temp via a staffing agency, the worker is on the agency's payroll and the company is a client. Co-employment risk exists if the company exercises day-to-day control, so Claude is told to research the applicable joint-employer standard where relevant. With Vendor/SOW, the engagement is company-to-company and the vendor entity employs the worker. The skill calls that one the "cleanest structure if facts support it."